Debug logs were no longer written by default in Claude Code as of version 2.1.71 (March 7, 2026), so a user who hit a problem partway through a session needed a way to start them. That release provided one: logging could be turned on mid-session with the slash command `/debug`.